**Posted or measured: the backflush check in Claude for Manufacturing**

Claude for Manufacturing, a plugin in Anthropic's claude-plugins-official repository, includes a skill called data-consolidate that joins a plant's system exports into one dataset. Two of the files it loads are the inputs from which the `quote-build` skill derives machine hours. A routing lists, for each part and operation, a work center, a setup time and a run time per unit, the run standard. Operation actuals list the hours booked and the quantity completed for each operation of a production work order.

Booked hours may have been posted from the standard instead of measured. The backflush check, defined in the skill's `join-keys.md` reference, looks for signs of that. Claude is told to run it in code, over every actuals row, once the join is complete.

The check has two tests. In the first, each row is held against the routing. Actual run hours are divided by quantity completed, and that result and the routing's run standard are expressed in one unit, for this comparison alone. A gap of 1% or less earns the row the value `probable_standard`.

In the second, work orders are held against one another. It applies to any part and operation with at least two closed work orders, and it compares their run hours per unit. When two or more land within about 1% of each other, every one of them becomes `probable_standard`.

The skill describes the flag as "Probable, not proven." It means the numbers look posted, and the plant may have knowledge that says otherwise. The report therefore names the evidence that would settle the question: the labor tickets for the operation, or the backflush setting that the ERP holds for that work center.